An application built on the Claude Agent SDK for TypeScript that keeps a local record of background tasks, keyed by `task_id`, needs to learn when one of them changes state. A task finishing, which takes it from `running` to `completed`, is one such change. Claude Code signals it with a system message carrying a `patch`, and the application merges that patch into the stored entry instead of overwriting the entry with it. The subtype is `"task_updated"`, and the type is `SDKTaskUpdatedMessage`.

```json
{"type": "system", "subtype": "task_updated", "task_id": "a5c2e8f41b09d7a36", "patch": {"status": "completed"}}
```

The example omits `uuid` and `session_id`.